**Reference: Tools in the CoinGecko Connector for Claude**

The CoinGecko connector for Claude provides twelve tools. A tool here is one named function that the connector makes available. The marketplace listing on claude.com names them in this order:

1. `compare-coins`
2. `get-categories`
3. `get-coin-history`
4. `get-coin-info`
5. `get-coin-market-chart`
6. `get-coin-markets`
7. `get-crypto-news`
8. `get-global-market`
9. `get-top-gainers-losers`
10. `get-trending`
11. `search-coingecko`
12. `send_feedback`

Nine of the twelve names begin with `get-`. The three exceptions are `compare-coins`, `search-coingecko` and `send_feedback`. Spelling matters for the last one: `send_feedback` is written with an underscore, while the other eleven names use hyphens.

**Capabilities described alongside the tools**

*Comparison.* The connector sets coins side by side, taking 2–4 of them at a time. The measures it compares are price, market cap, FDV and performance.

*Fundamentals.* It can pull a crypto project's fundamentals into Claude.

*News.* It retrieves crypto news at either of two scopes: globally, or for one coin.

*History.* A coin's past prices are available in two forms. One is a chart of price history across any date range. The other is a lookup of what the coin traded at on one specific past day.

The listing gives the tools by name and describes the capabilities in a separate paragraph, without pairing each tool to a capability.